A working folder in Claude Cowork is a folder on the user's machine that Claude reads from and writes back to. For a metrics narrative, the user drags in the inputs: the Amplitude or Mixpanel CSV export, the changelog if it is a flat file, and optionally last week's narrative for comparison. After the user points Claude at the folder, Claude reads those files and saves the narrative and chart images in the same place.